The `purview_sensitivity_labels` object has two parts: a `type` that says whether Anthropic read the file's Microsoft Purview sensitivity labels, and a `labels` array. Anthropic's Compliance API returns it in beta for Claude Enterprise organizations, though some don't get labels.

```json
{
  "purview_sensitivity_labels": {
    "type": "found",
    "labels": [
      {
        "label_id": "1e5447a7-0548-4856-b1af-4c253c3ad016",
        "entra_tenant_id": "f44a5b26-9898-45b5-9cf1-e62a1a758d3c",
        "set_at": "2026-09-30T14:02:11Z",
        "has_protection": false
      }
    ]
  }
}
```

Every entry has `label_id`, which is the label's GUID. The remaining fields can be `null` or absent.